SOC 2 is the first entry in the table of common compliance frameworks in the compliance-tracking skill, which belongs to Anthropic's Operations plugin (GitHub repository anthropics/knowledge-work-plugins). The skill gives the focus of SOC 2 as service organizations and names five key requirements for it: security, availability, processing integrity, confidentiality and privacy.